The certificate on a port authority's login server was issued by the authority's own certificate authority (CA). A developer is adding an `https://` route to that server in the MCP tunnel that Claude Enterprise uses for a berth-scheduling MCP server.

The tunnel's proxy has to trust that CA, and the setting depends on where the CA comes from. For a public CA, or one that you added to the proxy's image, set this:

```yaml
upstream:
  tls:
    include_system_cas: true
```

For any other private CA, which is the case here, set `upstream.tls.ca_file` to a bundle that holds the CA and is mounted in the proxy's container. Keep any CA that's already in the bundle.

These settings live under `gateway.config` in chart values, or in `config/mcp-proxy.yaml` on Docker Compose. All routes share them, so reuse any existing `upstream` key and keep what the other servers need.